**Declaring the `computer_toolset_20260801` toolset**

`computer_toolset_20260801` is the toolset to declare for computer use on Claude Fable 5.2. Send the `tools` entry without `name` or display dimensions, drop the beta header, and update the agent loop for the toolset:

```json
{"type": "computer_toolset_20260801"}
```

The earlier type, `computer_20251124`, returns a 400 error on all platforms but Amazon Bedrock. Claude Fable 5.2 and Claude Mythos 5.2 accept it there; with the InvokeModel API, include this in the request body:

```json
"anthropic_beta": ["computer-use-2025-11-24"]
```